# Meeting minutes: planning Compliance API enablement across a Claude Enterprise tenant

**Present:** the primary owner, a parent organization owner, and the admins of two Claude Console organizations, Research and Product.

**1. Tenant layout.** The group reviewed the terms. A Claude Enterprise tenant has exactly one parent organization, where identity, SSO and SCIM are centralized. The workload organizations under it are its linked organizations. This tenant has one in claude.ai and two in Claude Console.

**2. Who enables it.** The primary owner had planned to use `claude.ai/admin-settings/api-access`, which is the right page when the parent is not enrolled in Centralized Management. This parent is enrolled, so the task passes to the parent organization owner, who uses the API keys page of admin.claude.com.

**3. Reach.** One action is enough. Enablement happens at the parent level and cascades to all linked organizations, claude.ai and Claude Console alike.

**4. Product.** This linked organization does not have Enterprise Frontier Safeguards (EFS), so its admin has nothing to switch on in Claude Console. Its route is a request to whoever manages the parent, or to the account team. The request was made in this meeting.

**5. Research.** Its admin reported that the organization has accepted the EFS and Enterprise Data Controls terms. Acceptance turns on the Compliance API for that organization, and a linked Console organization in that position skips the standard setup steps.

**6. What begins on enablement.** Activity recording starts when the Compliance API is enabled. For Claude Enterprise organizations, transcript capture for local sessions, meaning sessions on users' machines, starts as well.

**Action:** the parent organization owner enables the Compliance API at admin.claude.com.